**How do I get Node 24 in a Managed Agents cloud sandbox? `node` is 22.**

Source the switch script:

```bash
source use-node-24
```

That moves the current shell to Node.js 24. Cloud sandboxes in Claude Managed Agents (beta), the Anthropic-managed containers for `cloud` environments, have both Node.js 22 and Node.js 24 installed. Version 22 is the default, so a plain `node` command runs it until you switch. Because the change applies to the current shell, run your Node.js 24 commands in the shell where you sourced the script.

Four package managers are available alongside Node.js: npm, Yarn, pnpm, and Bun.